External sharing and Email invitations outside your organization are the two settings to leave off when Claude artifacts should stay inside a Team or Enterprise organization. The first governs sharing with anyone who has the link, and the second governs inviting specific outsiders by email. Both are in Organization settings > Artifacts. One exception survives: any artifact that an Owner allowed individually for external sharing can still be shared by link.